The first `tool_result` for a call other than `wait` has three possible forms when you use async tools on the Claude Messages API. It carries `"status": "running"` once a slow tool's work has started in the background. It is an ordinary final result if a quick tool ran inline. It carries `"status": "failed"` for a missing input, an unknown tool name or the tool's own exception. A risky tool checks its approval and values against your own records before starting. In Python:

```python
{"type": "tool_result", "tool_use_id": tool_use_id, "content": f"Started the tests of {package}. They are still running.", "status": "running"}
{"type": "tool_result", "tool_use_id": tool_use_id, "content": f"Unknown tool: {name}", "status": "failed"}
```